Reviewing a junior colleague's Claude Code plugin, Anika finds an API token typed into a config file and a server address that starts with plain `http`. She wants a short checklist to attach to her review.

The skills in the plugin-dev plugin emphasize four practices under the heading "Security First":

- Input validation in hooks, the plugin's event-driven automation
- HTTPS/WSS for MCP (Model Context Protocol) servers
- Environment variables for credentials
- The principle of least privilege

Both of her findings are on the list. The token belongs in an environment variable, and the server address should use HTTPS or WSS. The remaining items give Anika two more things to inspect: whether each hook validates its input, and whether any component has more access than it needs.